**Q: We already have an agent memory store that wasn't created through Terraform. Can I bring it under the Anthropic provider's management?**

Yes, the `anthropic_beta_memory_store` resource in the Anthropic Terraform provider supports import. A memory store is a named container for agent memories, scoped to a workspace, and you import an existing one by its memory store ID, the unique ID of the form `memstore_...`. The `terraform import` command can be used, for example:

```shell
terraform import anthropic_beta_memory_store.example_beta_memory_store '<memory_store_id>'
```

Here `example_beta_memory_store` is the resource's name in your Terraform configuration, and `<memory_store_id>` is a placeholder for the ID of your existing store.